# Questions and answers: reading the result of a Tres Finance commit

A commit collects on-chain data for wallets in Tres Finance. The `tres-data-collection-commit` skill, from the TRES Finance plugin for Claude Code, triggers it with the `triggerCommit` mutation and then reports what came back.

**What does the mutation return?**
It returns three fields. `status` is a Boolean, `message` is a short string meant for people, such as `"Commit triggered"`, and `commitId` is a UUID that identifies the run so that the user can refer to the job afterwards.

**What do the two values of `status` mean?**
A value of `true` says the commit was accepted and enqueued. A value of `false` says the trigger itself failed.

**How is Claude told to respond to `false`?**
The skill has Claude call it a failure and display the `message` verbatim. Claude then offers next steps: running the commit again, checking the wallet configuration, or contacting support when the error is opaque.

**Can the wallets in one commit have different outcomes?**
Yes. Partial failure is possible, with some wallets collected successfully and others not. `status` and `message` are a top-level summary, so anyone who needs more detail should open Data Collection logs in the TRES UI.

**Does a balances-only commit leave the data in Tres untouched?**
No. Balances-only mode collects current balances without transactions, but it still writes: the per-wallet balance snapshots are updated. What Tres leaves out in that mode is transaction ingestion and nothing else.